The engineer who maintains a hotel chain's help desk clicks a link from the chain's support-software vendor and lands on a site that keeps mentioning a "platform" and a "partner". She also has a rollout penciled in for next week. The site is the Verification Portal, Anthropic's site for applying to programs, and both words are its names for the vendor whose product uses Claude. From the vendor's link, the chain can apply for zero data retention or Enterprise Frontier Safeguards (in beta). The application is for established organizations that Anthropic can verify from public records. Anthropic reviews each application, and the review can take several weeks, so a rollout that depends on approval should be scheduled with that wait in mind.